**A quarterly update for teams using the Zoom Probe SDK**

Once a quarter is the suggested interval for refreshing a browser matrix, and a team's own QA documentation is the suggested place to maintain it. That advice is aimed at developers working with the Zoom Probe SDK. It comes from the sample validation and drift notes in the Probe SDK skill of the Zoom plugin for Claude, a partner-built plugin published in anthropics/knowledge-work-plugins on GitHub.